A regulatory counsel starts each morning scrolling through agency announcements, most of which do not matter to his clients. He wants a digest of only the items above a level of importance he chooses.

The `reg-monitor` template in Anthropic's anthropics/claude-for-legal repository is a Claude Managed Agent template built for this. It matches the regulatory-legal plugin and watches regulatory feeds: the Federal Register, agency RSS and TR. It is directed with a steering event, the message sent to its session, of this form:

```
Check feeds as-of <date>, materiality: <threshold>
```

Three leaf workers (subagents) divide the job: feed-reader, materiality-filter and digest-writer. Only digest-writer has the `Write` tool. The template is a starting point that must be adapted to his firm's systems, and a lawyer still reviews, verifies and decides.